**Q: If I upload images through the Files API and pass a `file_id`, they take fewer tokens, so I can skip capping images. Correct?**

That's a misconception. Referencing an image by `file_id` through the Files API does not reduce the tokens the image costs, so it can't serve as a cap.

Its value on Claude models with preserved thinking is stability. The Claude API checks thinking blocks against the conversation as sent, and some content changes bytes between turns without anyone intending it. A URL fetched again or an upload encoded again are typical cases. The Files API is meant for that kind of content. To make images cheaper to keep, downscale them before the first request that includes them.